**`BetaClaudeTagSlackChannel`**

`BetaClaudeTagSlackChannel` is the object that the Claude API's beta Set Up Slack Channel endpoint returns, and it represents a Slack channel set up for Claude Tag. Its `type` is `"slack_channel"`. Its fields include `id`, `created_at`, `settings`, `slack` and `sources`. The `settings` field holds what the channel itself stores or, with `include_inherited`, what applies in it. For each setting, `sources` names the settings level, such as the channel or its workspace, that the value comes from.